# Annotated commit history: one team's upgrade to Claude Fable 5.2

The repository holds a Python Messages API service on Claude Fable 5.1 and the configuration for a Claude Managed Agents agent.

**Before any commit.** The team asked Claude for a read-only report:

```text
/claude-api list what breaks moving to claude-fable-5-2. Don't edit code.
```

**Commit 1: migrate the service.** They then ran the command that migrates an existing project:

```text
/claude-api migrate this project to claude-fable-5-2
```

The central edit was the model name:

```python
model = "claude-fable-5-1"  # Before
model = "claude-fable-5-2"  # After
```

*Note:* The service already met the rules that carry over from Claude Fable 5.1. It relied on always-on adaptive thinking and the default `high` effort, sent no assistant prefill, forced no tool choice, and omitted sampling parameters. Two organization-level rules are unchanged as well: 30-day data retention is required, and structured outputs are unavailable under customer-managed encryption keys (CMEK).

**Commit 2: change the agent's model.** *Note:* Messages API migration guidance doesn't govern this part. An agent follows the Claude Managed Agents steps for moving to a new model.

**Commit 3: update the advisor.** *Note:* The agent has an advisor, whose `model` is a second name to change. A Claude Fable 5.2 executor needs a Claude Fable 5.2 or Claude Mythos 5.2 advisor, so the team set `claude-fable-5-2`. The other accepted value is `claude-mythos-5-2`. This change belongs with the model change, so commits 2 and 3 shipped together.

**Commit 4: remove the speed setting.** *Note:* The agent's `model` object set `speed: "fast"`, which should be removed when migrating to either 5.2 model.